Priya maintains a logistics dashboard and has just moved to a new laptop. She starts the Claude Code CLI against her team's Microsoft Foundry resource and gets this message:

```
Failed to get token from azureADTokenProvider: ChainedTokenCredential authentication failed
```

The error has two fixes. The first is to configure Microsoft Entra ID on the environment. With Entra ID, Claude Code gets tokens through the Azure SDK default credential chain, for example from an `az login` session, and her identity needs the `Foundry User` or `Cognitive Services User` role on the Foundry resource.

The second fix is to set an API key. Priya opens her resource in the Microsoft Foundry portal, goes to **Endpoints and keys**, copies **API Key**, and sets it in Bash or Zsh:

```bash
export ANTHROPIC_FOUNDRY_API_KEY=your-azure-api-key
```

She replaces `your-azure-api-key` with the key she copied and starts `claude` again.